Running `bundle exec ruby quickstart.rb` and seeing Claude's search suggestions for renewable energy news printed in the terminal confirms that a first Claude API request works through the Ruby SDK. That quickstart program sends a single user message and prints the text blocks of the reply. The most useful thing to study next is whatever every Claude integration relies on, regardless of SDK language: system prompts, stop reasons, multi-turn conversations and other core patterns. Claude Platform groups these as Messages API patterns and teaches them in "Using the Messages API".